Diagnostic probes run by Zoom's Probe SDK are aimed at a domain, and that target is usually `zoom.us` or a diagnostic domain that has been approved for the purpose. An app that wants to keep this target in its `.env` file can follow the convention in the Zoom plugin's probe-sdk skill reference, part of anthropics/knowledge-work-plugins, which names the optional key `PROBE_DOMAIN`.